**Letting a Managed Agents session call code in your own application**

Suppose an agent needs a weather lookup that lives in your application. Claude Managed Agents handles this with a pair of events: `agent.custom_tool_use` arrives from the session with the inputs, and `user.custom_tool_result` goes back from your client after it has done the work for an allowed call. Blocking calls hold the session until all of them are resolved, whereas async tools can leave it in the `running` state in the meantime. Tools that work this way, on your side instead of Anthropic's, are called custom tools.